**Federation rules and client authentication: keeping matching JWTs out of a sandbox**

Federation rules and your app's client authentication share a weak point when an agent runs in a sandbox with a Linked billing customer's access token: a JWT that matches either one. Code holding such a JWT could authenticate as your app or as one of your service accounts. To keep sandbox code from obtaining one, give the sandbox no mounted identity token and no access to a cloud metadata server. This rule applies to Linked billing under Claude Platform OAuth, which Anthropic provides as a Beta Service.